# What a Finished Workflow Run Doesn't Prove

In Claude Managed Agents (beta), an agent can write a workflow, a program that runs other agents in session threads, and the server executes it as a run. The final event, `workflow_run.status_ended`, has a `result` that answers fewer questions than it seems to.

**`completed` doesn't prove that the work passed.** It says that the workflow finished running. Suppose one thread fails or can't be created. If the workflow lets that end the run, the result is an `error` of type `program_error`. The same kind of failure can also leave a run at `{"type": "completed"}`.

**`completed` doesn't prove that every phase ran.** A phase is a named stage listed in the `phases` of `workflow_run.created`, and a listed phase may never start. One at a time, in order and at most once each is how phases run, yet the API doesn't guarantee it. Several may be open at once, or one may be absent from the list.

**`stopped` doesn't prove who acted.** `{"type": "stopped"}` follows the agent stopping the run or the session being archived. The event doesn't distinguish them, and other causes shouldn't be ruled out.

To find failed work, read each thread's events. A run's threads are those whose `session.thread_created` event had its `workflow_run_id`. This Python function picks those events out of event dictionaries:

```python
def thread_created_events(events, run_id):
    return [
        e for e in events
        if e["type"] == "session.thread_created"
        and e.get("workflow_run_id") == run_id
    ]
```

Thread status events name their thread in `session_thread_id`, which is `sessionThreadId` in Java, `sessionThreadID` in PHP and `SessionThreadID` in C# and Go.